Adding Claude Code to a dev container you already maintain does not call for copying any files from Anthropic's example setup. The Claude Code Dev Container Feature handles the installation, and none of the example's files are required alongside it. They remain useful as an illustration of one possible arrangement. That example is the reference configuration in the `.devcontainer` directory of `anthropics/claude-code`, and the three files in it are `init-firewall.sh`, `Dockerfile`, and `devcontainer.json`.